**Q: I set up a recurring Claude task last week and now I can't find it. Where do I change it?**

On the web or in Claude Desktop, select **Scheduled** in the left sidebar or under **Explore**. You can also go straight to claude.ai/scheduled-task. From there, open the task to edit it.

A scheduled task is work you've asked Claude to run on a schedule, such as a weekday summary of Slack messages. These steps apply to the unified Claude experience, in which chat and Claude Cowork share one conversation. It's available on Pro, Max, and Ultra plans, and on Team and Enterprise plans where **Chat and Cowork unified** is turned on.